Kolena is a plugin listed in the Claude plugin marketplace on claude.com. With it, a user can send documents through their Kolena Agents without leaving a conversation, keep track of the processing while it happens, and then read what the Agents produced. The plugin works through the user's own Kolena sign-in, so the permissions attached to that person's Kolena account are the ones that apply.